Teams with data residency requirements, which are rules on where data is handled, can select a US data zone for the processing of their Claude requests. That zone is one of the options for where inference, the running of the model on a request, takes place. Anthropic announced this choice of location as part of Claude hosted on Azure in Microsoft Foundry.